# Annotated listing: printing a thinking summary from Claude Opus 5.6 in Python

The program below uses the Anthropic Python SDK to give Claude Opus 5.6 a hard planning task. It prints both a summary of the model's thinking and the answer.

```python
import anthropic

client = anthropic.Anthropic()

response = client.messages.create(
    model="claude-opus-5-6",                                   # (1)
    max_tokens=16000,
    thinking={"type": "adaptive", "display": "summarized"},    # (2)
    messages=[
        {"role": "user", "content": "Design a rollback plan for a schema change."}
    ],
)

for block in response.content:
    match block.type:                                          # (3)
        case "thinking":
            print("Summary:", block.thinking)                  # (4)
        case "text":
            print("Answer:", block.text)
```

**(1)** Adaptive thinking is always on for Claude Opus 5.6, as it is for Claude Opus 5.5 (`claude-opus-5-5`), and no request turns it off. Claude Opus 5 (`claude-opus-5`) differs: it thinks by default but stops when sent `thinking: {"type": "disabled"}` at `high` effort or below.

**(2)** Since thinking is already on, the useful part of this line is `display`, which sets what each `thinking` block returns. The field works with `type: "adaptive"` and also with `type: "enabled"` on models that support that legacy type.

**(3)** "Always on" doesn't mean that every response contains thinking. In adaptive mode, Claude Opus 5.6 decides whether to think and how much. Thinking can help with very hard tasks, but a request that doesn't need it can come back with no `thinking` block. When such blocks exist, they can sit ahead of the text. Matching on `block.type` handles both cases, while `response.content[0]` doesn't.

**(4)** With `"summarized"`, `block.thinking` holds a summary. With `"omitted"`, it is empty, and the block must still be passed back to the API.